# Decision Guide: Tool, Resource or Prompt for Your MCP Feature?

When you add a feature to a Model Context Protocol (MCP) server, you have to choose among three primitives: tools (functions that Claude calls), resources (data that your app fetches) and prompts (predefined workflows that users trigger). The three questions below point to a choice. They are high-level guidelines, so weigh them against the specific needs of your application.

**1. Does Claude need a capability it lacks?**
Choose a tool. Tools exist to extend what Claude can do. Suppose a person asks Claude to calculate the square root of 3 using JavaScript. Claude automatically decides to use a JavaScript execution tool, and that is how it provides an accurate answer.

**2. Does your app need data for its interface or for context?**
Choose a resource. Resources are the way to get data into your application. Common cases are:

- filling the autocomplete options in your UI
- adding context to a message before it is sent to Claude
- showing a list of the documents or files that are available

**3. Do you want to offer users a ready-made workflow?**
Choose a prompt. Prompts suit anything a user should be able to start on demand:

- predefined conversation starters
- templates for common tasks
- specialized workflows optimized for a specific use case

As a practice run, consider a document assistant with three planned features. Running code for Claude answers question 1 and becomes a tool. A file picker answers question 2 and draws on a resource. A reusable task template answers question 3 and becomes a prompt.